The Zoom web portal handles only the metadata of BYOS (Bring Your Own Storage) recordings and leaves the files in S3 alone. Deleting a recording in the portal removes its metadata while the S3 files remain. That metadata can be restored from trash within 30 days, which re-enables playback. Past 30 days it is permanently deleted and portal playback is lost, although the files are still in S3. The Zoom plugin for Claude recommends using APIs for full control over BYOS recordings.